Rosa is reading a neighborhood association's agenda in Claude Docs, shared so that she can only view it. She tabs to a link for the city's permit site and presses Enter, but a web address and some buttons appear instead of the site.

This is how website links behave in a Claude Docs doc you can only view. Return (Enter on Windows) on the link shows its address along with buttons to open or copy it. To visit the site, Rosa presses Return on "Open link," and the website opens in a new tab.

Focus may be on "Full URL" instead of "Open link." If so, she presses the Right arrow once to reach "Open link" and then presses Return.